**`system` and the first user message under preserved thinking**

The top-level `system` prompt and the first user message are both recorded in each later `thinking` block's `signature` on Claude API models with preserved thinking, such as Claude Fable 5.1, Opus 5.5+ and Sonnet 5.5+. Anything computed per request in either place can become a hidden edit. Check prompt assembly for the date or time, working directory, account or user line, git status, memory or instruction files re-read from disk, feature flags, model or client version strings, and token or turn counters. A changed value invalidates the thinking blocks that follow it.